A venture associate prints the Monday funding briefing on the office's black-and-white printer and wonders whether a generated slide will survive the trip to paper. The funding-digest skill, part of the partner-built S&P Global plugin in the anthropics/financial-services GitHub repository, is designed so that it does. Its color rules are marked "enforce strictly." Company logos are the only full-color elements and appear as-is. Capital IQ deal links use muted blue, `2B5797`, which is the only non-monochrome text color besides the semantic red and green used for negative and standout signals. Color is never applied to backgrounds, accent bars, decorative shapes or section dividers. Outside of logos and links, the slide should look correct printed on a black-and-white printer. For any uncertain element, the skill's rule is "When in doubt, leave it gray."